The founder of a two-person medtech startup expects many rounds of edits to her trial protocol and wants to track every change. She asks what format the finished draft arrives in and whether it suits that way of working.

The clinical-trial-protocol skill in the anthropics/healthcare GitHub repository ends with Step 5, which concatenates the protocol sections into `waypoints/protocol_complete.md`. The notes for that step describe this file as the final deliverable in markdown format and say, "The protocol is production-ready markdown suitable for version control". She can put that one markdown file under version control.

The skill also states that the protocol is a draft for planning and discussion purposes only. It does not constitute regulatory approval or a final study protocol, and IRB review and approval are required before study initiation.